Pausing compliance recording in Claude Console is possible, but whatever goes unrecorded during the pause is lost for good. No later step recovers activity that was missed while the Compliance API was off. The control that does this is the **Compliance API** toggle, which an organization admin can switch off in a standalone Claude Console organization (one without a parent organization) that doesn't have Enterprise Frontier Safeguards.